`betas` is an optional List of String argument on the `anthropic_beta_spend_limit` resource in the Anthropic Terraform provider. Its values are sent in the `anthropic-beta` header, in addition to the provider's own `betas`. Changing only this list updates the resource in place. If the API stops accepting one of the values, correct the list and run:

```shell
terraform apply -refresh=false
```